**Access, the second Claude Enterprise deployment decision**

Access is the second of the five decisions in a Claude Enterprise rollout, and it is taken once the organization's groups have been created. It settles which groups get which surfaces, and when. Surfaces are the places where members use Claude, for example Claude chat, Claude Cowork, Claude Code and Claude for Microsoft 365. The aim is timing that follows the rollout strategy: each surface reaches a group at the point when the strategy calls for it, instead of everything being switched on at once.